Priya is building a trip-planning assistant in Python. When Claude asks for two lookups in one reply, her draft code appends a separate message for each answer, and she wonders how the history should really look.

With extended thinking and tool use on Claude Sonnet 5.5 through the Claude API, all `tool_result` blocks for one assistant turn go back together in a single user turn. A `tool_result` is the block that carries a tool's output back to Claude. The assistant turn is appended first, exactly as received with its thinking blocks. The user turn holding every result follows it, and then the follow-up request is sent. In this Anthropic Python SDK code, `run_tool` is Priya's own function:

```python
full_conversation.append({"role": "assistant", "content": response.content})

tool_results = []
for block in response.content:
    if block.type == "tool_use":
        tool_results.append({
            "type": "tool_result",
            "tool_use_id": block.id,
            "content": json.dumps(run_tool(block.name, block.input)),
        })

full_conversation.append({"role": "user", "content": tool_results})
```